To learn what finally triggered a conversion, a marketer can hand all the credit to the final interaction beforehand, accepting that awareness and nurture go uncounted. To judge top-of-funnel effectiveness instead, the full 100% can go to the very first interaction, which leaves out nurture and conversion drivers. The `/performance-report` skill in Anthropic's marketing plugin calls these attribution models last touch and first touch respectively.